The Admin API gained the ability to manage admins on January 7, 2027, in most Claude Console organizations. Before that date, a request to remove an admin or to change an admin's role failed. The same request can now succeed. Anyone who runs a script that syncs members from another system should look at what the script sends for admin accounts, since a removal or role change that never went through before may take effect.